The owner of a small bike shop maintains a parts lookup agent on Claude Managed Agents (beta header `managed-agents-2026-04-01`) through the Claude Console rather than in code. He wants it to stick to two manufacturers' sites, trim very long catalog pages, and favor local results. He has found controls for only some of this.

The settings live in two places. Allowed or blocked domains are on the agent form: the **Built-in tools** card has a `web_search` row and a `web_fetch` row, and each tool's domains are set from its own row. He enters the manufacturers as allowed domains on both.

The other two settings are edited in the **Raw** view of the agent's configuration. There he sets `max_content_tokens` on `web_fetch`, a positive integer capping the fetched content included in the context, and `user_location` on `web_search`, which localizes search results.